**Previewing or skipping the picker when importing into Claude Code**

To see what would come over from Codex, Gemini CLI, or Cursor without changing any files, add `--dry-run` to Claude Code's `/import` command. To bypass the interactive picker, add `--yes`, as in `/import codex --yes`. A non-interactive run with `-p` reports the configuration it discovered and supplies a command for confirming the import. Cursor needs v2.1.265 or newer. None of this works through a Claude apps gateway, with feature-flag fetching disabled, or on Microsoft Foundry, Amazon Bedrock, Claude Platform on AWS, or Google Cloud's Agent Platform.